**I assumed RailCore only does live train tracking in Claude. Is there anything for planning a trip ahead?**

Live tracking is only part of it. The RailCore connector for Claude also supplies planning information for Indian Railways journeys. You can ask for a train's timetable and for its food halts. If you know a place but not its railway station, RailCore gives the stations near that place. It can also show how busy trains look around a date. The listed tools include `get_train_schedule`, `food_at_halts`, `stations_near` and `rush_signal`. Once you have chosen a train, booking happens on IRCTC, since RailCore cannot book tickets.